An architecture firm can use a Claude model in its own organization that the vendor of its specification-checking tool has no access to. Since the firm now pays for the tool's usage, the vendor plans a "use your own model" dropdown.

That dropdown wouldn't work. The firm pays through Linked billing, a beta feature of Claude Platform OAuth, and Claude API requests that you bill to a customer still run in your organization. Your rate limits, usage tier, model access, and service tier apply to them. Setting `bill_to` to `user_profile` in `billing_policy` decides who is charged, at the customer's own rates, and leaves the request subject to your settings.

The vendor should list only models that its own organization can access, and plan capacity so that its own rate limits cover traffic from all linked customers.